Google Tag Manager Skills by PaidSync.ai, a plugin in the Claude marketplace, can be used in two ways. It works from an export of a Google Tag Manager container, or it works live through the PaidSync connector bundled with it, which connects to mcp.paidsync.ai. According to PaidSync's listing, the skills ask for the user's approval before any change.